# Worked example: adding a helper method to the Anthropic Python SDK

Suppose a contributor to anthropic-sdk-python wants to add a hand-written helper and expose it as a method on a generated resource class. The repository's CLAUDE.md shapes each choice along the way.

**Placing the logic.** Most of the SDK is generated from the OpenAPI spec, while helpers, tool runners, credentials and middleware are written by hand. The generator never touches `src/anthropic/lib/`, `examples/` or `tests/lib/`, so code placed there is not exposed to regeneration. The contributor puts the helper in `src/anthropic/lib/`.

**Exposing the method.** The resource file is generated. Edits there survive, since new generator output is merged with them, but the merge can conflict. Altering an existing method's parameters, or how it builds the request, is likely to conflict at the next spec change. Adding a new method is usually fine, even a large one. The contributor follows the pattern of `AsyncWork.poller` and `AsyncWork.worker` in `resources/beta/environments/work.py`: whole methods added after the generated ones, with the `lib/` imports inside the method body.

**Checking the work.** The entry points are `./scripts/{bootstrap,format,lint,test}`, and any pytest arguments go through `./scripts/test`. The scripts use `uv`, but the contributor does not call it directly here, because direct calls are only for adding a dependency or running an ad hoc script.

**Choosing the branch.** Ordinarily the PR targets the default branch, which is `main` in the public repository; elsewhere, `gh repo view --json defaultBranchRef` shows its name. If the helper serves an unreleased API feature, the PR targets that feature's own branch. Those branches get force-pushed, so the contributor rebases with:

```sh
git rebase --onto <new-base> <old-base-sha>
```